For years a researcher at a small analytics company has kept one unsolved problem in a notebook. She uses AI for routine chores and wonders whether it could matter for the thing she has never cracked.

Mikhail Parakhin, Shopify's Chief Technology Officer, describes that kind of case on Office Hours with Boris Cherny, a series on claude.com. He explains why, in his view, the real payoff of working with Claude is doing what wasn't possible before. His example is a problem he had chased for seven years: "I came up with a solution to a problem that for seven years I’ve been trying to solve … I cannot solve it without the model, but the model cannot solve it without me either." By his account, the solution needed both his contribution and the model's.